# Choosing how to adjust a Claude Tag weekly digest

Claude Tag can post a weekly status digest in a team's channel through a routine, a task that Claude runs on a schedule. Once the routine exists, each kind of adjustment has its own method.

**One line of this week's digest is wrong.** Reply under the digest post with the correction. Claude includes it in the next digest.

**A single item needs following.** Reply under the post and ask Claude to watch that item. The next digest includes it.

**The routine's scope should change.** Write a message that describes the change to what the routine covers. Claude applies it starting with the next run.

**Relevant work happens somewhere the digest does not read.** Add a source with another message. A second channel is one option, and the week's merged pull requests are another. The list of sources does not have to be complete when the routine is first created.

**The team no longer needs the digest.** Stop the routine by naming it in a message. Stopping is easy to reverse, because a single message sets the routine up again later.

The main choice is between a reply and a change to the routine. A reply under the post suits a correction or a single item to watch, while a described change suits what the routine covers from then on. Replying, changing the coverage and stopping the routine are each open to anyone in the channel, so none of them has to wait for the person who created it.